A community college student has a research paper, a vocabulary quiz, and a final exam all in the same month, and she would like one tool for all three. Solvely.ai's Claude-powered learning companion covers each, alongside its homework support and interactive visualizations. For the quiz, Solvely uses Claude to generate study guides, flashcards, and quizzes in a gamified form, with playful interaction and immediate feedback in place of passive memorization. For the paper, it assists with research, paper formatting, and proper citations. For the final, it offers personalized test preparation that adapts to her learning style and knowledge gaps, with the aim of stronger testing strategies and deeper mastery of the subject. Anthropic's case study on Solvely describes these features.